**What is inside the `session.usage` event in Claude Managed Agents?**

*I'm building a cost dashboard and keep seeing `session.usage` on the stream. What fields can I pull from it?*

The `session.usage` event is a snapshot of what a Managed Agents session has consumed so far. It carries five things:

- The session's cumulative token totals.
- `list_cost`, an object shaped `{amount, currency}` and rounded to the nearest cent.
- `active_seconds`, the time figure that runtime cost is priced on.
- `server_tool_use`, which holds counts of server tool requests.
- An echo of the session's `budget`, present only when a budget is set.

Because the token totals are cumulative, treat the latest event as the running total for your dashboard instead of adding successive events together. A missing `budget` echo means the session has no budget.